Messages API, Message Batches API, Models API and similar requests return 403 from a `limited` cloud sandbox in Claude Managed Agents (beta) when an organization other than the session's owns the key. Messages API requests that redeem a fallback credit are restricted further: they fail with 400 even on the session's organization's key, and with 400 or 403 on another organization's key. Both errors reach sandboxes in stages from December 14, 2026.